Code Mode, an experimental and off-by-default Claude Code feature, does not change how a task is given. The user still describes the task in a prompt, and Claude writes JavaScript to carry it out. A single piece of that code can do three useful things: run commands in parallel, use the result of one call in the next call, and return just the part of the output that Claude needs to read. Code Mode requires Claude Opus 5.5, Sonnet 5.5, Haiku 5.5, Fable 5.2, or a later model.